An engineer at a shipping company has been handed a list of Zoom function names and needs to know which order to call them in before her Windows app can sign in. The authentication guide in the Zoom plugin, part of Anthropic's knowledge-work-plugins repository, lays out the sequence for the Zoom Windows Meeting SDK. The app first calls `InitSDK`. It then calls `CreateAuthService`, attaches an event listener with `SetEvent`, and calls `SDKAuth` with the JWT (JSON Web Token). After that it must process Windows messages, a step the guide marks as critical, and wait for the `onAuthenticationReturn` callback. One step is optional and comes right after `InitSDK`: registering a Network Connection Handler for proxy detection and waiting for `onProxyDetectComplete()`. The guide says this is needed only behind a corporate proxy or for SSL certificate handling, and most apps can skip it.